**How to set the organization default model and effort level (Claude Enterprise plan)**

You need to be a Primary Owner, an Owner, or a member whose custom role grants the Identity & Access permission. Both settings are under Default model in Organization settings > Models.

*Choose the model that new conversations start on*

1. Open the model dropdown under Default model.
2. Pick one of two options. "Use Anthropic's recommended default" follows Anthropic's recommended model and updates automatically as new models are released. "Choose a specific model" lets you name the model yourself.
3. If you picked "Choose a specific model," select a model from the list. Only models enabled under Model access, on the same page, can be selected.
4. Click "Save changes."

A specific model is not guaranteed to stay on the same version. When a newer version of it is released, your default may move to that version. The Models page displays the date in advance, and your organization can opt out of the update.

*Choose the effort level for new conversations on that model*

1. Open the effort level dropdown under Default model.
2. Select "Use Anthropic's recommended default effort," which updates automatically when the recommendation changes, or select a level from the list.
3. Click "Save changes."

The levels on offer depend on the model, and some models have no effort level settings at all. Your organization's effort cap for the default model, meaning the highest level members may select on it, also limits the choice: the default effort can't exceed that cap. If you later lower the cap below the current default effort, the default effort drops to match it.